Following an older walkthrough, Wen types `/agents` in Claude Code v2.1.198, expecting a wizard that builds a specialist helper for her mobile project. The wizard isn't there. She asks Claude to make the helper instead, a file appears, and the helper still isn't available.

The `/agents` wizard was removed in Claude Code v2.1.198. A custom subagent is created by adding an agent markdown file in `.claude/agents`, which Wen can write herself or ask Claude to create for her. Her second problem comes from timing: her project had no `.claude/agents` directory when the session began. If that directory didn't exist when the session started, Claude Code has to be restarted to load the new subagent. Wen restarts Claude Code and can then delegate to it.